**Q: What does the Claude in Microsoft Foundry production webinar actually walk through?**

The on-demand webinar "Claude in Microsoft Foundry: Building agents for production," listed on claude.com, walks through three things. First, it shows how to deploy Claude models in Microsoft Foundry, where they are generally available. Second, it covers how to connect those models to real business workflows. Third, it goes through how to apply the governance and observability controls that production systems require. The session is for developers and architects who have finished experimenting and are ready to bring a Claude-powered agent into production on Azure.